**How does browser sign-in to the console on a self-hosted Claude Managed Agents server relate to the CLI login? Are they separate systems?**

They share one application in your identity provider. The console on your server signs people in through the application registered for terminal login, the one developers use when they run `cma-server-admin login`. That is the native ("public") application with no client secret and the authorization code grant with PKCE, which the administrator adds to the issuer entry through `login_client_id` and `login_scopes`.

Sharing the application doesn't mean the console is ready as soon as terminal login works. Console sign-in has setup of its own that you still need to finish. If you haven't registered the terminal login application yet, do that, because the console relies on it.